**Just inherited a Claude Managed Agents project with no notes. Is there a search call or a `/list` route to see which agents and sessions exist?**

A plain `GET` on each collection URL gives you the lists. Use `https://api.anthropic.com/v1/agents` for agents and `https://api.anthropic.com/v1/sessions` for sessions. The two requests send identical headers: the API key, the version, the Managed Agents beta header and the JSON content type.

```bash
HEADERS=(
  -H "Content-Type: application/json"
  -H "x-api-key: $ANTHROPIC_API_KEY"
  -H "anthropic-version: 2026-10-21"
  -H "anthropic-beta: managed-agents-2026-04-01"
)

curl https://api.anthropic.com/v1/agents "${HEADERS[@]}"
curl https://api.anthropic.com/v1/sessions "${HEADERS[@]}"
```

These are the same URLs used for creating agents and sessions; there the method is `POST` with a JSON body.